**If I leave the output setting alone, what will the restock report from Anthropic's Small Business plugin actually look like?**

The restock skill's default is a visual artifact: an HTML page in the house style. The lead stat tile shows the total committed, in dollars. Each SKU (an individual product) gets a row with its velocity, stockout date and reorder size, set in tabular-nums. Anything already inbound, meaning ordered and on its way, is marked with a pill.

The purchase order documents and any import file come along with the page. The skill describes them as working files, "not second deliverables," so the HTML page is the main thing to review.